# Lesson and self-check: the default visual style of Claude Sonnet 5

A *house style* is the look that a designer returns to when a brief leaves the choices open. Claude Sonnet 5 might show one on open-ended frontend and design work. It reads well for certain briefs, yet it can clash with enterprise apps, healthcare and fintech products, developer tools, and dashboards.

One remedy inserts a choice before any code is written:

```text
Before building, propose 4 distinct visual directions tailored to this brief (each as: bg hex / accent hex / typeface, plus a one-line rationale). Ask the user to pick one, then implement only that direction.
```

A second aid is a short system-prompt directive in `<frontend_aesthetics>` tags, aimed at the generic look that users call "AI slop." It rules out overused font families, cliched color schemes, predictable layouts and component patterns, and cookie-cutter design. It asks for unique fonts, cohesive colors and themes, and animations for effects and micro-interactions.

## Self-check

1. *What does each proposed direction contain?* A background hex value, an accent hex value, a typeface, and a rationale of one line.
2. *What does the proposal step achieve?* It breaks Claude Sonnet 5's default style and hands control to the user, whose pick is the only direction implemented.
3. *Which fonts does the directive name as overused?* Inter, Roboto, Arial, and system fonts.
4. *Which color scheme does it single out?* Purple gradients on white or dark backgrounds.
5. *Where is a fuller treatment?* In the frontend-design skill, at `plugins/frontend-design/skills/frontend-design/SKILL.md` in the anthropics/claude-code repository on GitHub.
6. *Does the directive conflict with the proposal step?* No. It works well alongside both proposed options and a concrete design spec.